**Can I rename the code execution tool to something like `python_sandbox`, and where does its input schema go?**

The name can't change, and there's no schema to supply. On the Claude API, the code execution tool's definition consists of two fixed fields and takes no additional parameters:

```json
{
  "type": "code_execution_20250825",
  "name": "code_execution"
}
```

`name` must be `code_execution`. `type` picks the tool version. Three versions are current, and every supported model accepts all of them: `code_execution_20250825`, `code_execution_20260120`, and `code_execution_20260521`. Switching versions means editing `type` while `name` stays the same. On Claude Haiku 4.5, programmatic tool calling and REPL state persistence aren't available, so the two newer versions behave like `code_execution_20250825` there.